**Q: Our agent browses web pages and has a memory store attached with default settings. A prompt injection would only affect that one session, right?**

Not with the defaults. Claude Managed Agents attaches memory stores (beta, persistent storage shared across sessions) with `read_write` access unless you say otherwise. If the agent handles untrusted input, a successful prompt injection could make it write malicious content into the store. Untrusted input includes user-supplied prompts, fetched web content like yours, and output from third-party tools. The damage then outlasts the session, because later sessions that attach the store read that content as trusted memory. For any store the agent doesn't need to modify, set `access` to `read_only` in the session's `resources` entry.